# Missing Home, End, Page Up, and Page Down keys when using Claude artifacts

A shortcut in a Claude artifact may call for a key that a Mac laptop lacks. Home comes from the Left arrow, End from the Right arrow, Page Up from the Up arrow, and Page Down from the Down arrow, each pressed while holding Fn. A top row configured for brightness and volume calls for the same modifier, so F6 becomes Fn+F6 and Shift+F10 becomes Fn+Shift+F10.